**Q: If the Claude desktop app on Linux doesn't cover my setup yet, what should I use? And would the terminal version be a different Claude Code under the hood?**

Use the Claude Code CLI, the command-line interface. It's the alternative for anything not yet available in the Linux desktop app, which is in beta. It isn't a different engine: the CLI runs the same Claude Code engine as the desktop app.

The CLI also supports a wider range of Linux distributions. The desktop app is limited to Debian-based systems (Ubuntu 22.04 or later, Debian 12 or later), so someone on Fedora or Arch would run the CLI. Check the Claude Code system requirements to confirm that your distribution qualifies.